**Primary Owner exports of a removed member's projects in Claude Team and Enterprise**

The Primary Owner of a Claude Team or Enterprise organization can always export a removed member's project data and chats, though custom data retention settings may affect this. Exporting is separate from restoring. When the member is added back with the same email, there is no way to restore or transfer their previous projects, or the chats associated with those projects, to their account.